**Text has nowhere to go before the field is clicked**

Searching a site takes a click on the search box, the query itself and a press of Enter, and each step usually needs the one before it. A model such as `claude-opus-5-6` can request all three in one turn of the browser use tool, as `left_click`, `type` and `key` blocks. Finish each call before starting the next, following their positions in `response.content`, and visit every `tool_use` block whether there is one or many. A turn with several such calls is called a batch action.